**`httpx2`: origin and role in the `anthropic` package**

`httpx2` began as a fork of the Python HTTP library `httpx` and is the maintained one that the `anthropic` Python SDK adopted for its 1.x releases. The fork is API-compatible: it offers the same classes as `httpx`, and they behave the same way. Where 0.x releases of the SDK used `httpx` as their HTTP layer for Claude API traffic, 1.x uses `httpx2`. A developer who already knows `Timeout`, `Limits` or `HTTPTransport` from `httpx` finds those names again under `httpx2`.